**Moving a Ruby app over to Claude's tool runner, and I can't find the spot where my JSON schema gets pasted in. What am I missing?**

There is no such spot, because the Anthropic Ruby SDK produces the schema for you. With the tool runner, a beta helper that runs your tools whenever Claude calls them, each tool is a subclass of `Anthropic::BaseTool` with three parts. `doc` sets the tool description, `input_schema` points to a class that declares the expected parameters, and `call` holds the code that runs.

```ruby
class CalculateSumInput < Anthropic::BaseModel
  required :a, Integer, doc: "First number"
  required :b, Integer, doc: "Second number"
end

class CalculateSum < Anthropic::BaseTool
  doc "Add two numbers together"
  input_schema CalculateSumInput

  def call(input)
    (input.a + input.b).to_s
  end
end
```

The SDK automatically converts those declarations to the appropriate JSON schema format.